After moving a fleet-maintenance service to non-blocking calls, a Java developer finds that the old for-each loop over Claude message batches (groups of requests submitted for batch processing) no longer fits what the list call returns.

The Anthropic Java SDK's asynchronous client, reached through `client.async()`, delivers paginated results differently. The list call returns a `CompletableFuture<BatchListPageAsync>`, and `autoPager()` on that page returns a `com.anthropic.core.http.AsyncStreamResponse`. The code subscribes with a callback, which receives each batch while the SDK fetches additional pages as needed.

```java
import com.anthropic.models.messages.batches.BatchListPageAsync;
import java.util.concurrent.CompletableFuture;

CompletableFuture<BatchListPageAsync> pageFuture =
    client.async().messages().batches().list();

pageFuture.thenAccept(page -> page.autoPager().subscribe(batch -> {
    System.out.println(batch);
}));
```

This lambda only sees items. Reacting to a failure or to the end of the results takes an `AsyncStreamResponse.Handler` or `onCompleteFuture()`.